**Q: An MCP tool gives my sandboxed script unstructured output, and I need a typed object. Can a small model convert it?**

Yes, for single-shot calls outside loops. When a Model Context Protocol (MCP) tool has no `outputSchema` in programmatic tool calling (model-written code calling tools from a sandbox), the host can expose an `extract(value, ExpectedType)` helper. It is host-brokered, going through the same stub-interception path as MCP tool calls, so the sandbox itself never opens a network connection. The helper routes to a small model, for example Claude Haiku or Gemini Flash, to coerce the value into `ExpectedType`. Expect added per-call latency, and note that this extraction can hallucinate or drop fields. Validate the result against `ExpectedType` before using it.